**Limits of a plugin pin**

A pin, in the Plugins API for Claude Enterprise, keeps members on one version of a plugin while new builds are checked. You set it by setting `served_version_id`, and a plugin cannot be unpinned afterwards. The guarantee differs by where a new version comes from. Your own uploads are always held back until you promote them. A version that an administrator saves in claude.ai is not always held back, and it can become the served version even though the plugin is pinned.